Max output for Claude Mythos 5.2 is 128K tokens, a figure that describes the synchronous Messages API limit. A higher ceiling of 300k output tokens exists in beta on the Message Batches API through the `output-300k-2026-03-24` header. That header is listed for nine models: Claude Opus 5.5, Opus 5, Opus 4.8, Opus 4.7, Opus 4.6, Sonnet 5.5, Sonnet 5, Sonnet 4.6 and Haiku 5.5. Mythos 5.2 is not among them.